Lena, an independent recruiter, asks for help drafting overdue email replies every few days, usually after a candidate has nudged her twice. The drafting goes fine. Her trouble is remembering to ask.

Claude Duet (research preview) suits this because it is a proactive agent: it doesn't have to wait to be asked, and it can keep an eye on her work while she is away. That lets Lena hand over the whole responsibility where she would have given a single task. The single-task version is "Draft replies to the emails that are waiting on me." The ongoing version is "Don't let anyone wait more than two days for a reply from me. Draft the replies and bring them to me to send." The same shift works for invoices or meeting preparation, such as "Make sure I never walk into a meeting unprepared."